An inventory built from the Admin API's service account endpoints, or from the service accounts you created yourself, misses one account that carries Claude Managed Agents (beta) session usage: the `svac_...` account managed by Anthropic. It is visible on the **Usage** page of the Claude Console instead. Open the **Account** filter and it appears under its ID, or switch **Group by** to **API key** and its usage carries the label **Managed Agents**.